Thirty seconds can pass between pings during a long pause in a structured-output stream from Claude Opus 5.6 or Claude Sonnet 5.6, and the content arrives in bigger chunks, so a client's idle timeout should be generous. The token budget of the Claude API request deserves similar slack. Some output may use up the allowance without ever appearing in the response, so a reply expected to be 1,000 tokens long calls for roughly 2,000 in `max_tokens`.